Marcus leads a small mobile team and has built a Claude Code plugin that enforces the team's release checklist. He wants everyone who clones the app to get it, so he commits the folder to `.claude/plugins/`. A teammate pulls the change and finds nothing new.

Claude Code doesn't scan a project's `.claude/plugins/` directory. There are two supported ways to share a plugin through a repository. Marcus can place the plugin directory, including its `.claude-plugin/plugin.json` manifest, under the project's `.claude/skills/`. Alternatively, if the plugin is offered by a marketplace, he can list it under `enabledPlugins` in the repository's `.claude/settings.json`:

```json
{
  "enabledPlugins": {
    "release-checklist@team-market": true
  }
}
```

Because this content comes from the repository, each teammate has to accept the workspace trust dialog for that folder before Claude Code loads the plugin.